# Five Numbers to Remember for Custom Agent Skills on the Claude API

A custom Agent Skill is a folder of instructions, scripts and resources that you upload so that Claude can use it through the API. Its `SKILL.md` file opens with YAML frontmatter that holds a `name` and a `description`. Five limits govern what you can upload and how far a workspace layout can grow.

| Number | Applies to | Rule |
|---|---|---|
| 64 characters | frontmatter `name` | Maximum length |
| 255 characters | `display_name` | Maximum length of an explicit value |
| 1,024 characters | frontmatter `description` | Maximum length |
| 30 MB | whole upload | The total must stay under it, measured uncompressed |
| 1,000 | workspaces per organization | Default ceiling |

Length is only part of each rule. The `name` accepts lowercase letters, numbers and hyphens and nothing else, and it cannot use the reserved words `anthropic` or `claude`. The `description` cannot be empty. Neither frontmatter field may contain XML tags.

The `display_name` is looser. You can omit it, in which case it derives from the `name` in `SKILL.md`, and two Skills in the same workspace are allowed to carry the same value.

Compression does not help with the 30 MB figure. A folder holding 45 MB of reference files is over the limit even if its zip archive shrinks to 12 MB.

The workspace count matters to multitenant platforms, where the recommended layout is a separate workspace for each tenant, because the workspace is the isolation boundary for custom Skills. An organization that needs more than 1,000 workspaces for tenant isolation contacts its account team.